**The `lspServers` key in a Claude Code plugin manifest**

`lspServers` declares language servers (LSP servers) in a Claude Code plugin's `plugin.json`. It takes a `.json` file path, an inline map from server name to config, or an array containing either kind. Claude Code reads `.lsp.json` at the plugin root before anything else, then goes through the declared configs in order. A server name that is declared later replaces an earlier server of that name. The inline form looks like this:

```json
{
  "lspServers": {
    "go": {
      "command": "gopls",
      "args": ["serve"],
      "extensionToLanguage": { ".go": "go" }
    }
  }
}
```